**Selecting Fable 5.2 in Claude Code**

Fable 5.2 is selected in Claude Code through the `fable` alias, either in a session or at launch, and it requires Claude Code v2.1.321 or later (`claude update` upgrades).

```text
/model fable
```

```bash
claude --model fable
```

Claude apps gateway sessions are the exception: there the `fable` alias gives Fable 5, so run `/model claude-fable-5-2` to get Fable 5.2.